Two dates in late January 2026 mark milestones for interactive user interfaces over the Model Context Protocol (MCP). On 2026-01-28 the foundational proposal was marked Final, and on 2026-01-26, just before that, the first stable specification was published. The proposal in question was SEP-1865, and the specification was the one for the MCP Apps extension.